**Worked example: three views of one meeting calendar**

A developer working on the email agent in `anthropics/claude-agent-sdk-demos` (a Claude Agent SDK demo) wants a week calendar, a list of upcoming events and a timeline. The demo's proposed UI State and Components Specification covers this with one piece of UI state, meaning stored structured data with a state ID, and three React components.

**Share the state.** A single state can feed several different visualizations, so the events are stored once under `meeting_calendar`. Each `ComponentTemplate` points at it. The `id` and `name` values in this TypeScript are illustrative:

```typescript
const weekView: ComponentTemplate = {
  id: "calendar_week_view",
  name: "Week calendar",
  stateId: "meeting_calendar"
};

const upcoming: ComponentTemplate = {
  id: "upcoming_events_list",
  name: "Upcoming events",
  stateId: "meeting_calendar"
};
```

The timeline gets a third template with the same `stateId`.

**Place the views.** The design allows three presentations for a component: inline, panel and modal. The developer might show upcoming events inline, give the week calendar a panel and open the timeline as a modal.

**Make a view interactive.** Components can start actions and pass them parameters. Each component receives these props:

```typescript
interface ComponentProps<T = unknown> {
  state: T;
  onAction: (actionId: string, params: Record<string, unknown>) => void;
}
```

An Accept button in the upcoming events list calls `onAction` with the ID of the accept-meeting action and a parameters object that identifies the event.

**Follow the change.** The action writes the updated events to `meeting_calendar`. That change goes out over WebSocket to all connected clients without delay, and components re-render automatically when their state changes. One click in the list therefore updates the week calendar and the timeline as well, on every client that is connected.